Program officers at a charitable foundation each write their own notes on grant agreements. Some use bullets, others write paragraphs, and the foundation's counsel cannot line two agreements up or trace a note back to the clause it came from. A developer is asked to fix both problems.

Claude fits on both counts. It can generate structured summaries that follow a predetermined format, so legal professionals grasp key points quickly and compare documents easily, even when the language is complex or full of jargon. It can also be prompted to include accurate citations for every legal point it references, which makes the summary easier to review and verify.

The developer fixes a template with counsel (grantee, amount, reporting duties, termination) and puts it in the prompt. The prompt also instructs Claude to cite the clause supporting each statement.